# An acquisition in sequence with the corporate-legal plugin

The `corporate-legal` plugin in Anthropic's Claude for Legal repository has named agents that match the stages of a deal. Their outputs are drafts that an attorney reviews.

**Diligence.** Tabular Diligence Review (`/corporate-legal:tabular-review`) works over a data room and returns a table with one row per document, citing every cell. Issue Extractor (`/corporate-legal:diligence-issue-extraction`) reads the documents in the virtual data room (VDR) and pulls out issues by house categories and materiality thresholds.

**Deal papers.** Diligence findings feed the Material Contracts Schedule Builder (`/corporate-legal:material-contract-schedule`), which builds the disclosure schedule by measuring those findings against the purchase-agreement threshold. The Board Consent Drafter (`/corporate-legal:written-consent`) prepares unanimous written consents in house format and includes a precedent search.

**Approaching close.** Closing Checklist Driver (`/corporate-legal:closing-checklist`) keeps track of each condition, consent, document and filing that is blocking close. Data Room Watcher is a scheduled agent without a command, and it monitors the VDR for new uploads and posts the closing checklist's status on schedule.

**After close.** Integration Runbook (`/corporate-legal:integration-management`) lays out a phased post-closing integration plan, with consent tracking and weekly status.

**Entity upkeep.** The Entity Compliance Tracker (`/corporate-legal:entity-compliance`) computes filing deadlines across jurisdictions and entity types, and it also runs health audits.